The entity-compliance skill belongs to the corporate-legal plugin, also called the Corporate Counsel plugin, in Anthropic's GitHub repository anthropics/claude-for-legal. It acts as an entity compliance tracker. From the entity table in the user's practice profile it builds and maintains a file named `compliance-tracker.yaml`, calculates filing deadlines for each entity in each jurisdiction, and surfaces the filings that fall due in the next 30, 60 or 90 days.